Yusuf is a technical writer who drafts long instructions for Claude Code in his terminal. English is his third language, so he has been composing each prompt in a word processor to catch typos and then pasting it over.

Claude Code can flag those mistakes directly. Version 2.1.235, released on August 18, 2026, added a `spellcheck` setting that underlines misspelled words in the prompt input as you type. It relies on a spell checker already installed on the machine: `aspell`, `hunspell` or `ispell`.

The setting is optional, so Yusuf has two things to do. He makes sure one of those three programs is installed, and he turns on `spellcheck` in his Claude Code settings. Misspelled words are then underlined while he writes, and the detour through the word processor goes away.